`managedMcpServers`, the managed setting in Claude Code v2.1.259 or later that provides remote MCP servers to all users, can be edited while interactive sessions are running, and those sessions apply the edits. A newly added server connects when the updated settings arrive, with no restart. A changed entry makes the session reconnect using the new definition. A removed server is disconnected once the session reads the changed settings. The exception is a non-interactive (`-p`) run, which keeps a removed server until the run ends.